Travelers in the US who want to check what flights and hotel rooms cost at the moment, and whether they are available, can do that research inside Claude. Real-time pricing and availability for these two kinds of travel come from the Expedia plugin, which is listed in the Claude marketplace. US travelers are currently the group it is offered to.